An industrial-pump manufacturer has zipped its updated sales plugin, which now includes a call-preparation command. A developer wants a short Python script to publish it with a note that administrators can read later.

In a Claude Enterprise organization, Anthropic's Python SDK does this through the Plugins API. Open the archive in binary mode and pass it in a list to `versions.create`, after the plugin ID:

```python
client = anthropic.Anthropic()

with open("dist/sales-toolkit.zip", "rb") as archive:
    version = client.organization.plugins.versions.create(
        "plugin_01Hq3vX8kZcN2mB7pR4tY9wL",
        files=[archive],
        release_notes="Adds the call-prep command.",
    )

print(f"id: {version.id}")
```

The `release_notes` text appears in claude.ai's version history. The call needs an Enterprise Admin API key with `write:plugins`. The plugin must be organization-owned and in a `manual` marketplace, and the manifest's `name` must equal the plugin's `name`.